**Checking the MongoDB server version in the fraud-review cookbook**

To check which MongoDB server version it is working with, Anthropic's fraud-review cookbook for MongoDB Atlas and Claude Managed Agents has a helper called `supports_rank_fusion`. It is not defined in the notebook. It sits next to the cookbook's index names and its tunable settings, all gathered in a single module of the claude-cookbooks `mongodb_on_cma` setup package. A reader looking for any of those three items should open `config.py`.